`connector_tool` is a resource type found in the permission rows of a Claude Enterprise custom role. It points at a single tool, with the connector given in `connector_id` and the tool in `tool_name`. Paired with the action `use`, it lets the role use that tool. The Admin API returns such a row like this:

```json
{
  "type": "rbac_role_permission",
  "resource": {
    "type": "connector_tool",
    "connector_id": "mcpsrv_01WxYzAbCdEfGhIjKlMnOp",
    "tool_name": "search_tickets"
  },
  "action": "use"
}
```